# Design note: following Claude Desktop Code sessions from away

How you follow work in the Code tab of Claude Desktop from another device depends on the session type.

**Cloud sessions.** You can check progress or steer Claude in a different direction at any time, and you can monitor them from claude.ai/code or the Claude mobile app.

**Local and SSH sessions.** These need Remote Control, the feature that connects a session to your other devices. For a single session, flip its **Remote Control** switch or type `/remote-control` in the prompt box. To verify the connection, read the **Remote Control** switch in the **Environment** card of the session details panel.

**Automatic connection.** New local and SSH sessions connect at start according to the Remote Control dropdown in settings. A managed-settings value of `false` for `remoteControlAtStartup` is the exception to that. Before any dropdown choice has been saved, Desktop falls back to `remoteControlAtStartup` in your user or managed settings. With no saved choice, this entry in `~/.claude/settings.json` keeps new sessions from connecting, and it also stops terminal sessions from connecting automatically:

```json
{
  "remoteControlAtStartup": false
}
```

This user-level entry isn't the route to take where managed settings set the key to `true`.

**A limit on unattended SSH work.** A task in an SSH session can continue while Desktop is disconnected. With a Claude account, however, an expired sign-in can stop it.